An agent's memory store tends to collect duplicates, contradictions and outdated entries over many sessions. On the Claude API, the Managed Agents API offers a job that has Claude reorganize such a store using past transcripts. The capability is limited to a select set of models, Claude Opus 5.6 and Claude Sonnet 4.6 among them, and its status is research preview. Claude Managed Agents calls these jobs dreams.